**How to query nested order items in Snowflake**

These steps follow the sql-queries skill, defined in data/skills/sql-queries/SKILL.md within the Data Analyst plugin of Anthropic's anthropics/knowledge-work-plugins repository. Marked `user-invocable: false`, the skill guides Claude in writing correct, performant, readable SQL for dialects such as Snowflake, BigQuery, Databricks and PostgreSQL.

1. **Read single values.** VARIANT is Snowflake's type for semi-structured data. Follow a colon path and cast the result, as in `data:customer:name::STRING` or `data:items[0]:price::NUMBER`. `GET_PATH(variant_col, 'path.to.key')` and `PARSE_JSON` are also available.

2. **Expand the array into rows** with `LATERAL FLATTEN`:

```sql
SELECT
    t.id,
    item.value:name::STRING as item_name,
    item.value:qty::NUMBER as quantity
FROM my_table t,
LATERAL FLATTEN(input => t.data:items) item
```

3. **Handle dates.** Truncate with `DATE_TRUNC('month', created_at)`, the form PostgreSQL and Redshift share, and format with `TO_CHAR(created_at, 'YYYY-MM-DD')`, as PostgreSQL does. Do not borrow BigQuery's versions, which reverse the order and drop the quotes (`DATE_TRUNC(created_at, MONTH)`, `TIMESTAMP_TRUNC(created_at, HOUR)`) and format through `FORMAT_DATE('%Y-%m-%d', date_column)` or `FORMAT_TIMESTAMP`.

4. **Limit the work.** On a large table, define clustering keys instead of traditional indexes, and filter on the clustering key columns so that partitions are pruned. Choose a warehouse size suited to the query's complexity.

5. **Avoid repeating expensive steps.** Use `RESULT_SCAN(LAST_QUERY_ID())` rather than running a costly query again, and put staging or temporary data in transient tables.